How precisely should a function be labelled when it is offered to Claude as a tool? For the Claude API, the recommendation is a label that says exactly what the function does. Clear, descriptive examples include `search_database` and `send_email`, each of which pairs a verb with its object. A function that reports present conditions for a city follows the same pattern, so `weather` gives way to `get_current_weather`. The practice is to use specific tool names, set in the `name` field of the definition:

```json
"name": "get_current_weather"
```